One vault in Claude Managed Agents (beta) can store a token for an MCP server as well as a key that a CLI reads from an environment variable, and the two are looked up differently. For the token, the lookup value is the address of the server that the agent connects to, which is the MCP server URL (`mcp_server_url`). For the key, it is the variable's name, which the credential records as `secret_name`.